An admin at a chess-coaching platform picked the staging team's key from the list, saved, and only then noticed that this was the production workspace. She looks for a way to remove it and finds none. On Claude Platform, attaching a customer-managed key (CMEK), the key an organization holds in AWS KMS, Google Cloud KMS, or Azure Key Vault for Anthropic to encrypt its data with, is permanent. The key can't be detached, and another key can't be swapped in. To run production under the intended key, she creates a new workspace, attaches the right key there, and moves the traffic over. Rotation is a separate matter: changing the key material within the same key is supported, so routine rotation doesn't call for a new workspace. It wouldn't fix this mix-up, though, since the workspace would still be tied to the staging key.